**Before trying out a new MCP server in a desktop host**

Trying a freshly written Model Context Protocol (MCP) server from a real host starts with two checks: the host application has to be on the machine, and an existing copy has to be on its newest release. For the MCP weather server tutorial, including its Ruby version, that host is Claude for Desktop. The current version can be installed from https://claude.ai/download.